Members of a Claude Team or Enterprise organization don't lose their plugins when an update from the repository goes wrong: each plugin stays at its last synced version until an admin checks the failure message, corrects the repo, and syncs again. A successful update may need as long as 30 minutes, depending on the plugin count, since Cowork reads the manifest and validates every plugin before bringing the marketplace in line with the repo. If the latest commit matches the last-synced one, Cowork does none of this and skips it. The process is the organization plugin marketplace sync.